The technology fingerprint is Step 2 of Single-system mode in the `modernize-assess` command of Anthropic's code-modernization plugin for Claude Code. Backed by file evidence, it records five things about the legacy system: languages, frameworks and runtime versions; the build system and where its manifests are; data stores such as schemas, copybooks, DDL and ORM configs; integration points such as queues, APIs, batch interfaces and screen maps; and whether tests exist, with a rough signal of coverage.